**Q: Reviewers on my team spend ages on diffs from Claude Fable 5.1 because they include things nobody asked for. Will reining it in hurt results?**

No measurable harm was found. On open-ended feature work, Claude Fable 5.1 delivers the request and sometimes more: fixes to nearby code, extensions the task never mentioned, or more committed test files than the change warrants. It responds well to explicit instructions about what to leave out. With the instruction below, unrequested additions and committed test code drop substantially with no measurable change in task success.

```text
If, while working or testing, you find a pre-existing bug, a performance concern, or behavior the task doesn't mention, don't fix, optimize or extend it in this change unless the requested behavior cannot work without it; report it as a follow-up in your summary. Where the task is ambiguous, implement the reading its wording and the surrounding code most directly support, state that assumption in your summary, and don't build for the other readings as well. Verify your work however you like; scratch scripts and quick checks need not be kept. Commit tests only where the task asks for them or this repository already keeps tests for this kind of change, sized like the neighboring test files — roughly one focused test per stated behavior — and don't turn scratch checks into additional permanent test files. This is about extras only: implement every behavior the task asks for, completely.
```